Beginning or ending a cloud recording with the Zoom Video SDK for Web can fail, so the Zoom plugin's cloud recording guide awaits each operation within try/catch and reports any error. Ending a recording looks like this, where `recordingClient` is the result of `client.getRecordingClient()`:

```javascript
try {
  await recordingClient.stopCloudRecording();
  console.log('Recording stopped');
} catch (error) {
  console.error('Failed to stop recording:', error);
}
```

Beginning one uses the counterpart method, `await recordingClient.startCloudRecording()`, wrapped in the same way.